Which forms does a new van driver need to fill in? The man who runs a small courier firm in Ohio is asking that the week before his driver starts.

The onboarding checklist in the hiring-screener skill, part of Anthropic's Small Business plugin, answers with its paperwork group: the offer letter, employment agreement, the country's right-to-work and tax-withholding forms, direct deposit, emergency contact and any policy acknowledgments. In the US, those forms are the I-9 with supporting documents and the W-4 with its state equivalent. Role-specific items come last: a driving record consent for a driving role like this one, and certification copies where the work requires them.

For a business outside the US, the skill has Claude substitute the local equivalents, according to `Country` in the `## Business context` block.